Vybit Notifications, the Claude marketplace plugin for the Vybit notification platform, lists six tools for working with vybits, the platform's notification endpoints:

```
vybit_list
vybit_get
vybit_create
vybit_update
vybit_delete
vybit_trigger
```

These six open the plugin's tool list. They correspond to the listing's statement that Claude can create and manage notification endpoints and trigger push notifications with custom sounds.